The Set Workspace Rate Limits endpoint and the Claude Console's Rate limits page are the two ways to change a workspace's rate limits. The endpoint belongs to Claude Platform's Rate Limits API, needs Admin API credentials, and isn't available on Claude Platform on AWS. In the Console, choose the workspace from the **Workspace** dropdown menu, then click **Edit** next to a model. Organization-level limits are different: the Rate Limits API can't update them, and higher ones must be requested.